Once you've created a certificate authority (CA) for an MCP tunnel in Claude Enterprise and an Owner has added it, two things separate the possible installs: the location of the CA key, and who handles the server certificate for the tunnel stack's proxy. A key in the deployment, with issuing and renewal done by the setup component, describes "your own CA". A key in your own certificate system, with issuing and renewal done by you, describes "your own server certificate".